**Where to find guidance on carrying cell type labels to new data**

A researcher who has an annotated reference atlas and a new, unannotated query dataset may want to move the atlas's cell type annotations onto the new cells. The scvi-tools model scANVI can do this, and guidance on using it for the task is published in Anthropic's knowledge-work-plugins repository on GitHub. Within that repository, the bio-research plugin includes a skill named scvi-tools, and the document that covers this transfer is the skill's label transfer reference file, `label_transfer.md`.